Farmers text field observations to a crop-monitoring service written in Go. The handler currently decodes Claude's reply into a generic map and copies values into a struct one key at a time.

Structured outputs make Claude's response follow a schema, and the Claude Go SDK can use the struct itself as that schema. The feature is in beta, so the call goes through `client.Beta.Messages.New`. Give the fields `json` tags, declare a variable, and pass a pointer to it as `Schema`. The SDK generates and transforms the JSON schema from the struct, then unmarshals the response into that variable.

```go
type Observation struct {
	Field    string `json:"field"`
	PestSeen bool   `json:"pest_seen"`
}

client := anthropic.NewClient()

var obs Observation
_, err := client.Beta.Messages.New(context.Background(), anthropic.BetaMessageNewParams{
	Model:     anthropic.ModelClaudeOpus5_6,
	MaxTokens: 1024,
	Messages: []anthropic.BetaMessageParam{
		anthropic.NewBetaUserMessage(anthropic.NewBetaTextBlock("Aphids on the north field today.")),
	},
	OutputConfig: anthropic.BetaOutputConfigParam{
		Format: anthropic.BetaJSONOutputFormatParam{Schema: &obs},
	},
})
if err != nil {
	panic(err)
}
```